**Our admin says Cowork is being switched off for my role next week. We're on Enterprise. How do I keep a record of a task that ran on my own machine?**

Open that task in Claude Desktop and type this command in it:

```
/export
```

It saves a transcript of a Cowork task that stayed on your computer, meaning an earlier task that ran locally instead of in the cloud. Timing matters on Enterprise plans: once an admin turns off Cowork for your role or organization, these tasks open read-only. Run `/export` before the change takes effect, in each task whose transcript you want.